By default on Windows, nothing in Claude Code's settings prevents a long Bash command from being split into multiple arguments, and Git Bash puts a split command back together before it runs. To have the command handed over as one argument instead, at the risk of truncation, an administrator changes the Boolean `disableWindowsBashCommandSplit` from its default of `false` to `true`. User, project and local settings files are outside its scope: it goes only in organization-deployed managed settings, and it needs v2.1.319 or later.

```json managed-settings.json
{
  "disableWindowsBashCommandSplit": true
}
```